A retail shelf-audit tool sends store photos to Claude Opus 4.6, rescales the returned coordinates to draw boxes around products, and compacts long sessions when they reach a token count measured months ago. The team is moving to Claude Fable 5.2 (`claude-fable-5-2`) and intends to reuse all those numbers.

When migrating from Claude Opus 4.6 or earlier, the old measurements need redoing. The same text can take more tokens on Claude Fable 5.2, so the team should recount its prompts first. With new counts in hand, it revisits `max_tokens` (`maxTokens` in the Java and PHP SDKs, `MaxTokens` in C# and Go) and any compaction triggers, the thresholds at which history gets condensed.

The photos need attention too. Images come with higher resolution and higher token cost after this move, so the budget has to account for that, and the code that rescales coordinates must be updated.